**What happens to an MCP webhook subscription after the client crashes**

When a client crashes and abandons its webhook subscription, nobody has to list the server's subscriptions to find the leftover. Under SEP-3415, the MCP Events extension proposal created 2026-10-05, the subscription's time-to-live runs out and the orphan is cleaned up by TTL expiry. A subscription granted with no expiry cannot be removed this way. In that case the burden falls on the granting server, which agreed to it by issuing the subscription, and the cleanup method it uses is called failure-based collection.